**Type mismatches when adding an MCP toolset to my Go request**

I copied `[]anthropic.ToolUnionParam` and `anthropic.NewUserMessage` from my older Claude API code into an MCP Connector request, and the types don't line up. What are the right ones?

**Answer:** The MCP Connector is beta, so `anthropic.BetaMessageNewParams` expects the beta variants. In the Anthropic Go SDK, `Tools` is a `[]anthropic.BetaToolUnionParam`, the toolset goes in through `OfMCPToolset`, and user messages come from the beta helpers:

```go
Tools: []anthropic.BetaToolUnionParam{
    {OfMCPToolset: &anthropic.BetaMCPToolsetParam{MCPServerName: "my-server"}},
},
Messages: []anthropic.BetaMessageParam{
    anthropic.NewBetaUserMessage(anthropic.NewBetaTextBlock("List my open tickets")),
},
```

`MCPServerName` must match a server declared in `MCPServers`. Make the call with `client.Beta.Messages.New` and put `anthropic.AnthropicBetaMCPClient2025_11_20` in `Betas`.